An automated workflow that submits findings to Anthropic has to know when it can mark a Safety Case as answered. The signal arrives in the reply to the submission: the beta Safety Cases API sends back the case in its closed state with HTTP status 200, which means the response was received. On that returned case, `status.reason.type` holds the value `responded`.